**Q: The detail table in these dashboards scrolls anyway, so I assume I can show a couple of thousand rows at once and the build-dashboard skill has no objection?**

It does set a limit. The build-dashboard skill in Anthropic's data plugin (from the knowledge-work-plugins repository) describes the detail table as sortable and scrollable, but its DOM performance guidelines say to keep data tables to 100-200 visible rows. When there are more rows than that, the skill calls for pagination, which means showing the table one page of rows at a time. A table of two thousand rows should therefore be paginated. The skill's own pagination helper, `renderTablePage`, defaults to 50 rows per page.